Marcus wrote a script that should split connector usage by where it happened, but his rows contain nothing saying which Claude product produced them. His company is on a Claude Enterprise plan and his API key has the `read:analytics` scope.

His request is missing a grouping. Get Connector Usage includes the `product` field on a row only when the request grouped by `product`:

```bash
curl -g 'https://api.anthropic.com/v1/organizations/analytics/connectors?group_by[]=product' \
    -H 'anthropic-version: 2026-10-21' \
    -H "Authorization: Bearer $ANTHROPIC_API_KEY"
```

Each row then names the product behind its activity with one of five values: `chat`, `claude_code`, `cowork`, `office_agent`, or `chat_cowork_unified`. The last stands for Chat and Cowork unified, meaning Cowork's features inside claude.ai chat. These five are the canonical Cost & Usage product names, so Marcus can use those exact strings as the column keys in his breakdown and drop his own labels.